**Is Claude Fable 5.2 more expensive than Claude Fable 5.1?**

*I assumed newer means pricier. And does Claude Mythos 5.2 carry a premium?*

Input and output are actually cheaper, and Claude Mythos 5.2 costs the same as Claude Fable 5.2. Both use these USD rates per million tokens:

| Item | Price |
| --- | --- |
| Base input | $8 |
| 5-minute cache write | $10 |
| 1-hour cache write | $16 |
| Cache read | $0.20 |
| Output | $40 |

By comparison, Claude Fable 5.1 and Claude Mythos 5.1 charge $10 per million input tokens and $50 per million output tokens. Moving to the 5.2 models saves $2 per million on input and $10 per million on output.